A platform engineer runs a nightly shell script that edits the rules letting her CI jobs trade their identity tokens for Anthropic access tokens. She wants the script to confirm that each edit succeeded.

The Claude API's beta Update Federation Rule endpoint, `POST /v1/organizations/federation_rules/{federation_rule_id}`, answers a successful call with HTTP 200. The body is the rule itself, a `BetaFederationRule` JSON object whose `type` is `"federation_rule"`. A federation rule binds an external OIDC identity to Anthropic and mints OAuth access tokens. Her script can check for status 200 and that `type` value.

```bash
curl https://api.anthropic.com/v1/organizations/federation_rules/$FEDERATION_RULE_ID \
    -H 'Content-Type: application/json' \
    -H 'anthropic-version: 2026-10-21' \
    -H "Authorization: Bearer $OAUTH_TOKEN" \
    -d '{"description": "Nightly deploy jobs"}'
```

The token must be an OAuth access token with the `org:admin` scope, from `ant auth login --scope org:admin` or a workload identity federation rule. Admin API keys are not accepted. Updating an archived rule returns 400.